**Surely the best move in Claude Enterprise is to start everyone on the most capable model? Apart from cost, why would I do anything else?**

Task fit is the other main reason, alongside spend, to set model defaults or restrictions. Groups do different work. A coding team may get more out of starting on the most capable model, while a team doing routine drafting may not need that level of capability. In Claude Enterprise, a custom role can carry its own default model, so each group starts on the model that fits its work. A restriction, which limits the models a role can reach, keeps a costly model out of the picker for a group that won't gain significant benefit from it.